# Self-test: special cases of workload authorization grants

These questions concern workload authorization grants (WAG), the beta feature of Claude Managed Agents that lets an agent reach an MCP server as itself by way of a `wag` credential in a vault.

**1. A session runs an outcome evaluation. Whose access token does the evaluation use?**
It uses the token of the session's agent. An inline agent does the same, and neither is given a token of its own.

**2. You hold `acme-prod` and `acme-sandbox` on an issue tracker that exposes one MCP server URL. Can a single session use a credential for each?**
No. One credential per server URL is used in a session. Create a `wag` credential for each account, keep them in separate vaults, and set `aud_tenant` (the identifier of your account on the authorization server) accordingly. At session creation, reference just the vault for the account you want.

**3. Two vaults referenced by a session both contain a match for the same server, and one match is a `wag` credential. Does its type change the outcome?**
It doesn't. A `wag` credential is treated like any other MCP credential, both for matches across vaults and for duplicates within a vault.

**4. WAG leaves you with no secret to store. Does that make it eligible for zero data retention (ZDR)?**
The feature is not ZDR eligible, apart from self-hosted Managed Agents under Legacy ZDR.

**5. What happens to a session's transcript when the agent's work is finished?**
It persists. Sessions are stateful resources, and a transcript goes away when you delete it.